The Support contacts setting, which lets a Claude Enterprise organization pick who can reach Anthropic's human support team, was scheduled to become available in organization settings on June 1, 2026. Settings configured between June 1 and June 8, 2026 don't affect support routing during that window. Until the feature takes effect, organization settings show a notice that changes are pending.